`correct` and `usage` are the two return values that Anthropic's Python ticket classifier gains when it becomes an evaluation function. The first, `correct`, records whether Claude's predicted intent matches the actual intent supplied by a test case. The second, `usage`, is the Claude API call's token usage, from which cost is calculated using input and output tokens.

```python
# Deployed: classify_support_request(ticket_contents)
return summary, intent

# Evaluation: classify_support_request(ticket_contents, actual_intent)
return summary, intent, correct, usage
```